**Does it matter which 3xx code I send after my "add Claude login" form submits? And do security headers need touching?**

Both matter. The `POST` form that adds Sign in with Claude (beta) to a logged-in account must redirect with status 302 or 303. Avoid 307, because a 307 sends the form's contents on to the next address, and this form holds the account's ID and a CSRF token tied to the session.

The header to review is your Content Security Policy. If it has a `form-action` directive, add `https://auth.claude.com` to that directive, since that is where the browser goes for the user to sign in to Claude and approve your app.